**GET `/v1/organizations/desktop_config`**

A GET request to `https://api.anthropic.com/v1/organizations/desktop_config` on the Admin API returns a Claude Desktop deployment's configuration. The command below reads the Admin API key from `ANTHROPIC_ADMIN_KEY` and saves the result as `desktop-config.json`:

```bash
curl -sS --fail-with-body https://api.anthropic.com/v1/organizations/desktop_config \
  -H "x-api-key: $ANTHROPIC_ADMIN_KEY" \
  -H "anthropic-version: 2023-06-01" \
  -o desktop-config.json.tmp \
  && mv desktop-config.json.tmp desktop-config.json
```

curl writes to `desktop-config.json.tmp` first, and the rename runs only on success. A failed request therefore leaves the saved copy intact, with the error message in the temporary file.